**Our company has a parent organization with several linked ones under it. Can I use one key to read a plugin marketplace in a child organization?**

Yes, provided the key is the right kind. On the Plugins API's Get Plugin Marketplace endpoint (Claude Enterprise only), the optional `organization_id` query parameter selects a child organization to read instead of the organization the key was created in. This works for a key with the `read:org_audit` or `read:compliance_org_data` scope that was created for all of the parent organization's linked organizations. The `read:compliance_org_data` scope counts only while the Compliance API is enabled.

Give the child as its UUID or as its `org_`-prefixed ID:

```
GET /v1/organizations/plugin_marketplaces/{marketplace_id}?organization_id={organization_id}
```